A team that wants its agent to share context with teammates and with other agents can link its Notion workspace to Claude. Once linked, the agent can search the workspace, create pages, update existing ones and save its work back into Notion, as the Claude marketplace listing describes it. The integration that does this is the Notion connector, which the listing presents as a way to search, update and power workflows across tools.